On a whiteboard at a 3D-printer slicer company, an engineer has drawn three boxes labeled "today," "modest upgrade," and "best we can buy" for the agent that combs their codebase for bugs. Today means Claude Opus 5.5 alone at `medium` effort, the setting that trades cost for intelligence.

Anthropic's defect-search benchmark, run on Claude Managed Agents, fills in the boxes. The baseline scored mean F1 0.827 at $200 USD per run.

For the modest upgrade, Claude Fable 5.2 alone at `low` led the baseline by 3.9 points (95% interval 2.4 to 5.3) and cost 1.8 times as much, $357 USD. For the top box, Claude Fable 5.2 alone at `high` led by 8.2 points (6.8 to 9.6) and cost 2.8 times as much, $563 USD.

The Claude Fable 5.2 runs date from November 3 to 4, 2026, before its release, so the engineer should retest on the slicer's code.